**Questions and answers on the Epiq AI plugin for Claude**

*What kind of work is the plugin meant for?*
Its Claude marketplace listing names fact research in legal and compliance matters, and says that the plugin accelerates this research.

*How does it claim to make research faster?*
The listing's explanation is that Epiq AI™ project and matter information is surfaced directly in Claude. The information comes from Epiq AI, and Claude is the place where the user sees it.

*How does a user ask for something?*
Requests take the form of natural language queries, which are questions phrased in everyday words. The listing puts it this way: "Discover and analyze key information and documents using natural language queries."

*What does the listing say about security?*
It makes one statement on the subject: "Ensure data security and governance with the same Epiq AI permissions and controls." In other words, the listing's claim is that the permissions and controls of Epiq AI are also the ones applied when the plugin is used in Claude, and that this is how data security and governance are ensured.

*Whose claims are these?*
All three, on faster research, natural language queries and security, are made by the plugin's marketplace listing.

*Where is the plugin listed?*
Its page is claude.com/marketplace/plugins/epiq-ai, which carries an "Add to Claude" link.